The output template of the `stakeholder-summary` skill (commercial-legal plugin, Anthropic's claude-for-legal repository) carries a comment directly beneath its work-product header. The comment says to take the header off when the summary is forwarded outside the legal-privileged circle, and it gives a business stakeholder, a counterparty and a vendor as examples. It also asks for a check of the right marking before anything is forwarded.

```markdown
<!-- Remove the header above if forwarding outside the legal-privileged circle (e.g., to a business stakeholder, counterparty, or vendor). Confirm the correct marking for your jurisdiction and matter before forwarding. -->
```